**Mapping a Claude Tag record back to Slack**

To match a Claude Tag API response with your Slack data, read the IDs that Slack itself assigned. A workspace response gives just `workspace_id`, and a channel response adds `channel_id`. Both kinds also report settings with their sources, the object's IDs, and the setup and last-change times, while `type` reads `slack_workspace` or `slack_channel`. In this Claude Enterprise beta, Slack's IDs are nested in the JSON field named `slack`.